Microsoft's JWKS is the key set that a Claude for Office bootstrap endpoint, the admin-hosted service returning per-user config to the add-in, needs in order to verify the signature of the Entra JWT. The bootstrap command of the claude-for-msft-365-install plugin advises using a library for verification: `jose` on Node, `PyJWT` plus `cryptography` on Python, or `Microsoft.IdentityModel.Tokens` on .NET. The keys are published at this URL:

```
https://login.microsoftonline.com/<TENANT_ID>/discovery/v2.0/keys
```